**Ramp limits on the Claude API**

The Claude API limits how quickly an organization's token usage on a model can grow, in addition to capping how much it can use. The cap on volume is the rate limit, measured in input tokens per minute (ITPM) and output tokens per minute (OTPM). The cap on growth is the ramp limit. After a sharp increase in usage, requests can return a 429 error although traffic is still under both ITPM and OTPM. Even a burst of requests packed into a few seconds can count as a sharp increase.

The ramp limit has two parts: the organization's highest per-minute usage of the model in the recent past, plus a step. In any minute, usage may go as far as one step above that peak. Successful usage at a higher level raises the peak, and the ramp limit climbs with it. The climb ends at the rate limit.

The limit also moves downward. Following a period of lower usage it comes back down, but a floor called the starting amount holds it up. An organization that hasn't called a model recently still has that starting amount available.

Neither the step nor the starting amount is a universal constant. Both vary by model and can change, so an application should not hard-code them. The error message of a ramp limit 429 usually reports three figures: the current ramp limit, the step, and the rate limit. Those figures show how much the organization can send now, how fast that allowance can rise, and where it stops rising.